A team planning to cancel its subscription or delete its project should finish retiring its Sealed Safety Data bucket beforehand. The reason is that a workspace stays on the bucket through a cancellation, and it also stays on through a project deletion. This condition applies to Claude Models on Google Cloud (Anthropic managed) when a workspace uses customer-owned storage under the Enterprise Frontier Safeguards (EFS) beta. Retiring the bucket means taking workspaces off, waiting for new objects to stop, and then removing Anthropic's grants with the account team's confirmation.